**What is the "Investment Banking" thing in the Claude marketplace?**

Investment Banking is a plugin in the Claude marketplace, listed at claude.com/marketplace/plugins/investment-banking. Its listing describes it as "Investment banking productivity tools: client and market insights, deck creation, financial analysis, and transaction management." Those four areas set its scope: insight into clients and markets, building presentation decks, analyzing financials, and managing transactions. The listing has an "Add to Claude" button for adding the plugin, and it illustrates the plugin with example prompts for drafting deal documents, company profiles, merger analysis and lists of buyers.